A real-estate listing tool has Claude start a long neighborhood price analysis while the agent keeps uploading pictures of the house. The developer builds each turn in the order events arrive: the newest picture first, then the finished analysis. Turns built that way are rejected.

The analysis is an async tool call in the Claude Messages API. Its first `tool_result` had `status: "running"`, and the finished output arrives afterward as a late result. Late results have to come before any other content. Text or an image placed ahead of one produces a 400 `invalid_request_error` containing `` `tool_result` blocks must come before other content ``. This order of blocks triggers it:

```json
[
  {"type": "text", "text": "Here is the kitchen after the remodel."},
  {"type": "tool_result", "tool_use_id": "<id of the analysis call>", "status": "completed", "content": "Analysis finished."}
]
```

Arrival order is therefore the wrong rule for building the turn. The late result goes first, and the agent's picture and caption follow it.